`Sponsor` and `PR` are two header fields in a SEP, a Model Context Protocol (MCP) proposal file, as defined by SEP-1850 (created 2025-11-20). A sponsor is the Core Maintainer or Maintainer who champions the proposal through review. `Sponsor` gives that person's GitHub handle, or "None" while one is still being sought, and `PR` links to the pull request.

```markdown
- **Sponsor**: @github-username (or "None" if seeking sponsor)
- **PR**: https://github.com/modelcontextprotocol/specification/pull/{NUMBER}
```

SEP-1850 is Final and preserved historically; it does not track later protocol changes.